Neither Claude Fable nor Claude Mythos has a model listed for threshold compaction on Microsoft Foundry (hosted on Azure). The other hosting variant differs: Microsoft Foundry (hosted on Anthropic) lists Claude Fable 5.2, 5.1 and 5 along with Claude Mythos 5.2, 5.1 and 5. Threshold compaction is the Messages API beta that automatically summarizes older context after a token threshold is reached.